Employer visibility in Claude Academy depends on which Claude account or organization a course counts toward. An employer sees a learner's Academy data in only three cases: the learner enrolled in a course while signed in with the company's Claude organization, imported history from Skilljar (Anthropic's old course site) while signed in that way, or later moved a course into the organization. Courses that count toward a personal account are visible to no organization.